# Worked example: a recipe scaler on a food blog

Dana has a Claude Pro plan and a recipe scaler that Claude built in a chat. It is a legacy artifact, meaning one made in a chat that offers "Publish" in place of "Share." The same procedure applies on Free, Max, and Ultra plans.

**Publishing.** Dana opens the artifact, clicks "Publish," copies the public link, and sends it to her readers. The scaler now also appears in Artifacts or her library (claude.ai/artifacts), so she no longer needs the original chat to locate it.

**Embedding.** With the artifact published, she clicks "Get embed code" and receives code to paste into her website. Two of her sites should display it, so she lists both in the Allowed domains field with a comma between them:

```
example.com, example.org
```

**A reader without an account.** Luis follows the link and scales a recipe without having a Claude account. A sign-up request appears only if he reaches a feature that uses Claude.

**A signed-in reader.** Priya is signed in on the Free plan, so she can also copy and save the scaler, as can people signed in on Pro, Max, or Ultra. Any of its features that use Claude count toward Priya's own usage limits.

**Taking it down.** Clicking "Unpublish" would revoke access, but Dana weighs two consequences first. An unpublished artifact can't be published a second time, so sharing later would mean creating a new artifact. Any personal and shared storage data that the scaler used would also be permanently deleted.